**`"disabled"` and `"between_tools"`: fix invalid thinking manually**

`"disabled"` and `"between_tools"` both mean thinking is off for a Claude API request. When such a request to a model with preserved thinking, for instance `claude-haiku-5-5`, gets the 400 error "The block is bound to a different conversation", clear it by deleting the invalid thinking blocks yourself. The beta setting `prefix_mismatch_behavior: "drop_block"` is a poor fit here: it works only with thinking type `"adaptive"`, and changing to `"adaptive"` would turn thinking on and add output tokens.